**I'm new to the litigation-legal plugin and a little nervous about letting Claude edit my matter log. Am I right that I get to look at everything before /matter-close saves it?**

Yes. The matter-close skill in the litigation-legal plugin of Anthropic's claude-for-legal repository has a confirmation step that tells Claude to show you two things before writing: the full close entry and the YAML changes. The close entry is the record of how the matter ended. The YAML changes are the edits to the matter's row in `_log.yaml`, the plugin's matter log, and they follow this shape:

```yaml
status: closed
closed: [YYYY-MM-DD]
outcome: [resolution-type]
final_cost: [dollar amount]
last_updated: [today]   # close is the last touch; record it
```

Both are displayed for your review first, and writing comes afterward.